**`win = 0.5` on baseline rows**

`win = 0.5` is an example of the neutral value written on the baseline's own rows in a pairwise eval of a Claude-powered application. A pairwise eval has a judge compare each variant's output with the baseline's, which yields a comparative metric such as `win`. The baseline rows still need that metric filled in at its neutral value, because the report breaks when a primary metric is missing on the reference variant.